A message such as "Can't use Stripe" appears when a widget that Claude built needs an app it isn't able to use. Stripe is among most finance, health, and fitness apps that are excluded, as are QuickBooks, TurboTax, Credit Karma, and Strava, though a self-added connector, a website, or an email can still carry that kind of information. Also excluded are some other connectors listed under finance or health in the directory, connectors that start Claude Code sessions, Claude Data, and Claude Docs documents and sheets; Google Sheets works. These limits apply to custom widgets in Claude for iOS, in beta for Pro, Max, and Ultra plans.